**Quieting update pop-ups on training-room machines**

Marisa looks after the laptops in a hospital's staff training room. After each app update, trainees ask her about the prompt that advertises new things, and tips about new features appear in the middle of her lessons.

The laptops run Claude Desktop on 3P, the third-party deployment that administrators control through managed configuration. The key she needs is `disableFeatureDiscovery`, shown in the app as "Hide feature announcements". It is a boolean that defaults to false and has been available since version 1.21459.0.

```json
{ "disableFeatureDiscovery": true }
```

Setting it to true hides unprompted feature announcements, meaning the "What's new" nudge after an update and the new-feature tips. Release notes stay reachable, so a trainee who wants to read about changes can still open them.